**Troubleshooting: Claude still reaches files after a permission revoke**

*Applies to Claude's Microsoft 365 connector with work or school accounts.*

**Symptom.** An administrator revoked permissions in Microsoft Entra, yet Claude can still search or read OneDrive or SharePoint files.

**Cause 1: only `Sites.Read.All` was revoked.** `Files.Read.All` covers files stored in SharePoint too, so removing the Sites permission leaves a path open. Revoke `Files.Read`, `Files.Read.All`, `Files.ReadWrite.All` and `Sites.Read.All` together. That blocks file search, folder search, file reads and file write tools.

**Cause 2: the grant holds additional permissions.** Some Microsoft Graph permissions overlap, and a tenant's grant can include more than the connector now requests. Look through the grant and remove every other Files or Sites permission.

**Cause 3: admin consent ran again.** A repeated consent restores each permission that the connector requests. Anything that should stay removed has to be revoked another time.

**Cause 4: only certain people are affected.** Permissions granted to a single user outlive a tenant-wide revoke. They are listed on the app's User consent tab, and removing them takes Microsoft Graph or PowerShell.

**Not a fault: email attachments still open.** Revoking the file permissions leaves email working, and `Mail.Read` keeps attachments readable.

**Not available: blocking just one of the two services.** The connector offers no separate setting for OneDrive files or for SharePoint files. Its file search depends on permissions that span both: `Files.Read.All`, `Files.ReadWrite.All` or `Sites.Read.All`.